**Q: My Managed Agents client waits for `session.status_idle` before handling any custom tool call. Sometimes it hangs for ages. Isn't waiting for idle the right pattern?**

Not when the server has already shown a decision. In Claude Managed Agents (beta), check the `agent.custom_tool_use` event for `evaluated_permission`, the server's permission decision for the call. If it is present, act the moment the event arrives:

- `allow`: run the tool and send `user.custom_tool_result`.
- `ask`: send `user.tool_confirmation`.
- `deny`: do not run the tool.

The hang happens because a session stays `running` as long as it has other work to do, so an idle event for this call may arrive much later or never. Waiting for idle is correct only when `evaluated_permission` is absent. In that case, run the call once a `session.status_idle` lists its id in `stop_reason.event_ids`.